**Writing Claude's text to stdout as it is generated (TypeScript)**

For output that appears while Claude is still composing it, a TypeScript program using the Claude Agent SDK passes each chunk to `process.stdout.write`. The chunk is `event.delta.text`, read after confirming that the event is a `content_block_delta` with a `text_delta` delta. Those events exist only when partial messages are enabled, and the messages carrying them are identified by `message.type === "stream_event"`.

```typescript
import { query } from "@anthropic-ai/claude-agent-sdk";

for await (const message of query({
  prompt: "List the files in my project",
  options: { includePartialMessages: true, allowedTools: ["Bash", "Read"] }
})) {
  if (message.type === "stream_event") {
    const event = message.event;
    if (event.type === "content_block_delta" && event.delta.type === "text_delta") {
      process.stdout.write(event.delta.text);
    }
  }
}
```